**Claude Tag: looking back at past sessions**

Claude Tag can review earlier work in a Slack channel. Asked to look back, Claude lists the earlier sessions in that channel and reads their transcripts. There is one limit: it can't run a full-text search across those sessions. A request to look back should therefore name a timeframe or a topic, such as last week's sessions or the ones about a particular report.